Elena's pipeline removes duplicate Claude Code reply records by keeping one per API request ID. A colleague notices that some messages Claude sent to users have vanished from the cleaned table.

The ID is not unique per reply record. Claude Code's `claude_code.assistant_response` OpenTelemetry event comes in two kinds: a text reply, with no `tool_use_id`, and a message Claude sent by calling a tool, which has one (Claude Code v2.1.332 or later, and only while response text is included). On the second kind, `request_id` is the ID of the API response that held the tool call. When that response also has text, both kinds of event share one `request_id`.

Elena should stop treating a repeated `request_id` as a duplicate and check `tool_use_id` to see which kind each event is.